**How to Work Through the `zoom-video-sdk-android` Skill**

The `zoom-video-sdk-android` skill in the Zoom plugin for Claude supports Android apps with custom video sessions built on the Zoom Video SDK. Its "Start Here" list numbers nine files, and these steps follow that order.

1. Open `android.md` first.
2. Read the two concept files, `concepts/lifecycle-workflow.md` and then `concepts/architecture.md`.
3. Study the example in `examples/session-join-pattern.md`.
4. Move to `scenarios/high-level-scenarios.md` for the high-level scenarios.
5. Go through the three references in sequence: `references/android-reference-map.md`, `references/environment-variables.md`, and `references/versioning-and-compatibility.md`.
6. Finish with `troubleshooting/common-issues.md`, the ninth and last entry.

One more file sits outside the numbered list. Under its "Operations" heading, the skill links `RUNBOOK.md` and describes it as a "5-minute preflight and debugging checklist."

The skill also lists three key sources for further reading. Zoom's documentation for the Android Video SDK is at https://developers.zoom.us/docs/video-sdk/android/. The API reference has a separate address, https://marketplacefront.zoom.us/sdk/custom/android/index.html. For wider context, the skill names `../SKILL.md`, the skill file one directory up, as the broader guide.